The "check each tunnel" procedure for MCP tunnels in Claude Enterprise, which verifies a tunnel's certificates and tokens, has a prerequisite when an Owner's account could be compromised: secure that account first. Once the account is secured, run the check on each active tunnel in the organization. For every one of them, the engineer who runs the stack lists the expected certificate authorities, and an Owner compares the list with the tunnel's page.